A paralegal is asked to pull together a fast summary after a former contractor's lawyer sends a letter threatening suit. She has two worries: that someone will overlook a duty to keep records, and that the summary will circulate without any marking of its confidential legal status.

Anthropic's legal plugin covers both in the incident mode of its `/brief` skill, run as `/brief incident [topic]`. The skill tells Claude to flag any litigation hold or preservation obligations immediately. It also tells Claude to note privilege considerations and, if appropriate, to mark the brief as "attorney-client privileged / work product". The marking is conditional and is not applied to every brief. The template's "Immediate Legal Considerations" section covers preservation obligations and privilege concerns. Because the skill does not provide legal advice, a qualified legal professional should review her brief before it is relied upon.